# How Claude Code Action Treats Branches, History and Comments

Claude Code Action (`anthropics/claude-code-action`) is a GitHub action that lets Claude answer questions and implement code changes on pull requests (PRs) and issues. Several rules determine what it leaves behind in a repository.

The branch that receives the commits depends on where Claude was invoked. On an open PR, Claude pushes straight to that PR's existing branch. A closed or merged PR is handled differently: Claude cannot push to the branch of a closed PR, so it creates a new one. On an issue, Claude always creates a new branch with a timestamp.

The copy of the repository that Claude works from is a shallow clone, meaning a clone that holds only part of the commit history. The action does this for performance. PRs are cloned with `--depth=20`, which brings in the last 20 commits, and new branches use `--depth=1`, a single commit. A workflow that needs the full history can configure it in the `actions/checkout` step before Claude is called.

Pushes are also confined to one repository. Claude's GitHub app token is sandboxed to the current repository and cannot push to any other, so the action cannot work across multiple repositories. Reading public repositories is possible, but only when the action has been configured with tools for that purpose.

In the discussion itself, the action configures Claude to update a single comment instead of posting new ones, which avoids cluttering PR and issue threads. Progress updates and final results all appear in that one comment, where checkboxes show how far the task has advanced.